Anthropic's coding solutions page, at claude.com/solutions/coding, is the part of the Claude website addressed to software developers. Its headline presents Claude as "Leading AI for developers." The line below it describes Claude as "the not-so-secret advantage for world class engineering teams and software companies." Both phrases are Anthropic's own characterization of its product. The page also tells readers they can get complete insight into their codebase with Claude.